The Zoom plugin's Marketplace Publishing & ISV Guide, in the anthropics/knowledge-work-plugins repository, distinguishes three Zoom app types by visibility and use case. An Account-level (Private) app is visible to your own organization only and suits internal tools. A User-managed (Public) app is meant for individual users and suits user-facing apps. An Admin-managed (Public) app is installed by organization admins and suits enterprise tools. For publishing on the Zoom Marketplace, the guide says that you will create Public apps, a label that two of the three types carry.